**How to run the per-task LLM auditor**

Tier 3 of the task audit in the eval-audit-and-sweep skill (anthropics/cwc-workshops, `references/audit.md`) is meant for eval task sets beyond a few hundred items. It audits each task in its own isolated model call.

1. **Ask first.** The cost is roughly one cheap-model call per task, and it is the user's budget. The suggested offer reads: "I can run a per-task auditor over all N tasks, estimated cost ~$X. Want me to?"

2. **Fill the template.** Adapt the field names to the eval's schema. The inputs are:

```
TASK PROMPT:
{prompt}

REFERENCE ANSWER:
{gold}

GRADER BEHAVIOUR:
{grader_description}
```

The prompt tells the auditing model to be conservative and to flag only when reasonably confident.

3. **Collect seven yes/no flags.** They are `ambiguous`, `gold_suspect`, `answerable_from_memory`, `grader_too_strict`, `grader_too_lenient`, `trivially_cheatable` and `other`, each with a one-line reason if yes. The `answerable_from_memory` flag matches a separate checklist concern: a task about a real person, repository, paper or event may be solved from parametric memory (what the model already knows) even though it was meant to test retrieval or tool use.

4. **Parse the verdict**, which the prompt requests in this shape:

```
{"task_id": "...", "flags": {"ambiguous": {"flagged": bool, "reason": "..."}, ...}, "overall": "ok" | "review" | "broken"}
```

5. **Aggregate.** Cluster results by flag type and surface the top issues with example task IDs.

6. **Report with care.** The findings feed the report to the user, which is phrased as observations and suggestions, because the eval's author nearly always knows reasons for choices that look odd from outside.